**A CI runner with no API key still overrides the Google Cloud setup**

Removing API keys from a CI job isn't always enough to put the `ant` CLI on Claude Models on Google Cloud (Anthropic managed). A runner configured earlier for Anthropic's Workload Identity Federation keeps variables that rank above the Google Cloud project and workspace settings. Each has to be unset: `ANTHROPIC_IDENTITY_TOKEN`, `ANTHROPIC_IDENTITY_TOKEN_FILE`, `ANTHROPIC_SERVICE_ACCOUNT_ID`, `ANTHROPIC_ORGANIZATION_ID` and `ANTHROPIC_FEDERATION_RULE_ID`. Afterward, on the latest `ant` (1.43.0 or later), `ant auth status` should show `Google Cloud` as active.